**Q: I switched from iPhone to Android, and Claude used to manage my reminders. Which permission do I turn on to get that back?**

No permission will restore it. Reminders are exclusively available on Claude for iOS, so Claude can't create or manage reminders on Android.

Other time-related features do work in Claude on Android. It can set an alarm through your Clock app ("Set an alarm for 7 AM tomorrow"), start a timer ("Start a 20-minute timer for my workout"), and add events to your calendar once you grant calendar access ("Schedule a team lunch for next Thursday at noon"). Depending on what you want to be prompted about, one of these may cover the need.